The notes kept by a wedding-planning agent cover vendors, budgets and stray small talk. The developer wants the next cleanup to concentrate on vendor preferences, leave the venue checklist alone, and organize everything by couple.

On Claude Managed Agents, the cleanup is a dream, a research preview job on the Claude API that rebuilds a memory store using past session transcripts. Its optional `instructions` field (`Instructions` in the C# and Go SDKs) applies throughout the pipeline. It steers what gets read closely, what is merged or dropped, and how the output store is structured. High-level synthesis guidance suits it: focus areas, content to preserve unchanged, and conventions to apply across the store. As an argument to `client.beta.dreams.create` in the Python SDK, her three wishes become:

```python
instructions="Focus on vendor preferences; keep the venue checklist unchanged; group entries by couple."
```